An astronomy club's observing-plan tool sends two kinds of request to Claude Opus 5: older ones that say nothing about reasoning and newer ones that ask for it. A volunteer wants to compare the two groups and log the model's full internal reasoning.

There is nothing to compare. Omitting the `thinking` parameter on Claude Opus 5 runs adaptive thinking, and sending this is equivalent:

```
thinking: {type: "adaptive"}
```

Claude Sonnet 5 also runs adaptive thinking when `thinking` is omitted, and adaptive thinking is on by default on Claude Sonnet 5.5.

The log can't be built as imagined, because Claude Opus 5 never returns raw thinking tokens. For a real experiment, the volunteer can vary effort instead, since Opus 5 offers the full effort ladder through `max`.